An "AI Showcase" is a monthly session, suggested in Anthropic's Enterprise AI Transformation Guide, where AI pilot teams highlight their projects. The guide offers it as an example of a structured opportunity for cross-functional learning. Sessions should include live demonstrations of AI capabilities, before-and-after comparisons of work processes, and open discussion about challenges encountered and solutions discovered.